**Going back to a helper after it reports**

A lead agent in Claude Managed Agents (beta) may get a code review back and want the same reviewer to look again. It can message that reviewer later, and nothing from the reviewer's earlier turns has been lost. Follow-ups of this kind are not possible with agents inside a dynamic workflow run. They work for direct delegation because a subagent's thread persists until you archive it.